The **Enable Claude Tag** switch that covers a Slack workspace and the **Allow direct messages** toggle are the two controls that stop Claude Tag from answering in group DMs (direct messages among several people). Each has a side effect. Turning off the switch also stops Claude in the channels that follow it, and turning off the toggle also stops one-to-one DMs. No setting covers group DMs alone.